For `api_key_not_restricted_to_organization`, the error code on a Compliance API 400, the fix has two steps. First, create a new Console Admin API key inside the affected organization, which is a linked Claude Console organization with Enterprise Frontier Safeguards. Second, resend the request with that key. The replacement is restricted to the organization it was created in, unlike the old key, which predates the Compliance API turning on for that organization alone.